**`session_title` and `attachments` in `UserPromptSubmit` input**

`session_title` is passed to a Claude Code `UserPromptSubmit` hook when the session has a custom title. `attachments` is an array passed on v2.1.348 or later that describes images and documents sent with the prompt. Every entry in it has a `type`, either `image` or `document`. An entry can also carry a `media_type` and, for a saved image, a `file_path`. Files that the prompt references by path, for example with `@`, don't appear in the array.